**Claude Tag agent IDs can change**

An agent ID in Claude Tag identifies Claude in one Slack channel and forms the end of the subject in the tokens Claude uses to sign in to AWS. It changes when a channel is deleted and recreated. It can also change when a channel is shared with another workspace in your Enterprise Grid, or when that sharing ends. If an AWS role's trust policy is pinned to exact subjects, update the policy whenever the ID changes.